# How unified Claude works for Claude Enterprise users

Unified Claude is the Claude Enterprise experience in which chat and Cowork are one product. It isn't yet available to organizations that use zero data retention for Claude Code, the HIPAA-ready configuration, or customer-managed encryption keys.

**One place to ask.** Cowork no longer has a separate place to open, because it is part of every conversation. A user starts a conversation and asks for what they need, without labeling the request as a task. Claude decides whether the request calls for a quick answer or a bigger task, such as producing a finished document, analysis or deck. A quick question still gets a quick answer.

**Where the work runs.** Tasks run in the cloud. Someone can start a task on desktop and pick it up on web or mobile, if the organization allows it. Files on the user's own computer stay within reach through the Claude desktop app, which is also subject to the organization's permission.

**When Claude asks first.** The boundary is Claude's cloud workspace. By default, Claude works on files and code inside that workspace on its own, and it asks before most actions outside it. The word is "most", not "all", so users should not assume that every outside action produces a prompt. Whether a user can change this default is the organization's decision.

**What happens to history.** Old chats and Cowork sessions carry over when the organization makes the move. Sessions that were run locally are the exception to cross-device access: they stay on the computer where they ran. An employee who looks for such a session should go to that machine.